**Q: I'm briefing our retail leadership on AI. What upsides and obstacles does Anthropic's retail guide want leaders to understand?**

A: Anthropic's Enterprise AI Transformation Guide for Retail says leaders must understand both sides. On the opportunity side, it says AI offers significant productivity gains, inventory efficiency improvements that reduce markdowns, personalized customer experiences that increase conversion and lifetime value, and operational efficiency across customer service and content creation.

The guide names four challenges: the complexity of integrating technology across fragmented systems, customer privacy considerations, maintaining brand voice and quality standards, and building AI capabilities in organizations that lack deep technical expertise. A briefing that follows the guide would present the benefits and these four obstacles together.